The dangerous `rm` prompt in Claude Code asks for an answer before a risky removal command runs. In Claude Code 2.1.281, the prompt shown under `--dangerously-skip-permissions` and in auto mode gained a time limit. It waits 2 minutes, and if nobody answers, it denies the command and gives a rewrite hint, so unattended sessions keep going. Setting an environment variable turns the timeout off:

```bash
CLAUDE_CODE_DISABLE_DANGEROUS_RM_TIMEOUT=1
```